**My simulation has sent eight progress updates and is still going. May I keep just the latest one in the history to save tokens?**

Not yet. With async tools on Claude's Messages API, a call counts as running from its first `tool_result` with `status: "running"` until you send a final result. During that time, `messages` have to keep the call and all the results sent for it, including all eight updates. The API reads a call's state only from the conversation.

The rule loosens after the call ends: you then keep the call and its first result for as long as `messages` contain a later result of that call. To keep the history smaller in the meantime, put only unsent output in each update, apart from the job ID.